# Plugin Components in the create-cowork-plugin Schemas

Anthropic's GitHub repository anthropics/knowledge-work-plugins includes a plugin called cowork-plugin-management. Its create-cowork-plugin skill carries a reference file, `component-schemas.md`, which gives detailed format specifications for every type of plugin component. The file is meant to be consulted during Phase 4, when components are implemented. Three of those types are skills, agents and hooks, and each has a fixed location and format.

A **skill** is stored at `skills/skill-name/SKILL.md`. It is a Markdown file that opens with YAML frontmatter, a block of key-value fields at the top of the file. Two fields are mandatory. `name` is a lowercase, hyphenated string that matches the directory name, and `description` is a third-person string containing trigger phrases. A third field, `metadata`, is optional and holds arbitrary key-value pairs such as `version` or `author`.

An **agent** is also Markdown with YAML frontmatter, kept at `agents/agent-name.md`. It asks for more required fields than a skill does: `name`, `description`, `model` and `color`. The description states triggering conditions with `<example>` blocks. For `model`, the accepted values are `inherit`, `sonnet`, `opus` and `haiku`. For `color`, they are `blue`, `cyan`, `green`, `yellow`, `magenta` and `red`. An optional `tools` array restricts the agent to specific tools.

**Hooks** differ in format, since they are JSON and sit in `hooks/hooks.json`. A hook is attached to one of nine events. `PreToolUse` and `PostToolUse` surround a tool call. `Stop` fires when Claude finishes a response and `SubagentStop` when a subagent finishes. `SessionStart` and `SessionEnd` mark the edges of a session. `UserPromptSubmit` fires when the user sends a message, `PreCompact` before context compaction, and `Notification` when a notification fires.